**Q: Reading a coworker's Python code, I see the Claude client created with empty parentheses. How is it authenticating with no key passed in?**

It's picking the key up from the environment. The Claude SDK reads a Developer API key (the secret you create in the Claude Console) from the `ANTHROPIC_API_KEY` environment variable, so once that variable is set, the Python constructor needs no key argument:

```python
client = Anthropic()  # reads ANTHROPIC_API_KEY
```

The CLI takes its key from the same variable, which means one setting in your shell serves both tools. To run the code yourself, set `ANTHROPIC_API_KEY` to your own key first. If you would rather supply the key in code, for example after loading it from a secrets manager, pass it as `Anthropic(api_key=key_from_your_secrets_manager)`.